**Q: I'm building a debug logger that should see raw stream events along with the message so far. And what happens if the API sends an event type that my installed Anthropic TypeScript SDK version has never heard of?**

Subscribe to `streamEvent` on the `MessageStream` from `anthropic.messages.stream()`. It fires when a stream event is received from the API and does not fire when it is not streaming. The listener gets a `MessageStreamEvent` and a snapshot, which is an accumulated `Message` built up progressively over events.

```ts
stream.on('streamEvent', (event, snapshot) => {
  console.log(event, snapshot);
});
```

An event of a type your SDK version doesn't know is passed through as received, and the snapshot stays unchanged. One gap matters for a logger: `streamEvent` isn't fired for anything arriving before `message_start`.